**Q: My nightly cleanup script lists everything we've stored with Claude and deletes stale files. It makes a lot of calls. Is it running up our bill?**

No. File operations in the Claude Files API are free: uploading, listing and deleting carry no charge, so the script's list and delete calls cost nothing.

The charge appears when a file is put to work. Once a Messages API request references a file by `file_id`, the file's content is billed as input tokens. When you look for Files API spend, look at the messages that use your files, since a long document referenced in many requests is billed as input each time.